Thinking adds latency, so a team may be tempted to put "When in doubt, respond directly." in the system prompt of a Claude API app. That line applies to every turn, including the ones whose tasks need reasoning, and quality on those tasks can fall. The trade-off belongs to prompting for less thinking under adaptive thinking, Claude's per-request choice of whether and how long to reason. Comparing answer quality on the same requests with and without the line exposes any drop before release.